**Q: Update Slack Workspace took my model and instructions fine, then returned 400 once I added `{"type": "automatic"}` as the reply mode. Isn't that a valid mode?**

The mode is valid, but the target isn't. In the Claude Tag API (beta, Claude Enterprise only), `reply_mode` sets how Claude takes part in a channel, and only a channel can store it. A workspace refuses every value other than `null` with a `400`, including `automatic`.

A workspace's JSON always shows `reply_mode` as `null`, and sending `null` to it changes nothing. Either leave the field out of workspace requests, since each setting is optional, or send `null`. Then set the mode on each channel that needs it with Update Slack Channel.